"Anthropic managed" in the name Claude Models on Google Cloud (Anthropic managed) reflects who runs the service: the offering, launched on October 22, 2026, was the Claude API operated by Anthropic. Customers reached it through their own Google Cloud project. Access control belonged to Google Cloud IAM, and billing went through Google Cloud Marketplace. On launch day, fast mode for Claude Opus 5.5 also became available on this platform.